An application that wants at most ten page retrievals per turn from the Claude Messages API has to ask for that, because nothing limits web fetches by default. If two of the ten attempts fail, both still count toward the total. The bound is also looser under the beta Resumable Messages feature: resume a turn with a resumption token and each request gets its own allowance, which lets the turn go past ten. The optional web fetch tool parameter that sets this number is `max_uses`.